Code can end up running in another security context if a sandboxed process changes a file that a different user or a system process later accesses. Shell configuration files such as `.bashrc` and `.zshrc` are one route; system configuration directories and the directories holding executables in `$PATH` are others. The README of Anthropic Sandbox Runtime (srt) calls this limitation Filesystem Permission Escalation and ties it to write permissions that are granted too broadly.